The file `windows-reference.md`, titled "Meeting SDK - Windows Reference", belongs to the Meeting SDK skill of the partner-built Zoom plugin in Anthropic's knowledge-work-plugins GitHub repository. Its path there is `partner-built/zoom-plugin/skills/meeting-sdk/windows/references/windows-reference.md`. The document describes itself as a complete reference for the Zoom Meeting SDK on Windows and names three areas of coverage: dependencies, Visual Studio setup and troubleshooting. The Zoom plugin as a whole is a Claude plugin for planning, building and debugging Zoom integrations.